Natural-language queries over every security-critical log, with an audit available for each investigation showing exactly what Claude looked at, is an arrangement already available to human analysts at one company. Michael Moore reports it while discussing how to give AI agents useful but controlled access to security data, in a December 2026 article on longer-term projects for defenders. The company he is describing is his own, Anthropic.